In a distributed system with multiple workers calling Zoom, token refreshes can collide. The Zoom plugin for Claude, in Anthropic's knowledge-work-plugins repository, lists this as "token refresh contention" among the fallbacks of its High-Volume Meeting Platform pattern. Its remedy is to hand the refresh to one component, which holds a distributed lock while it works. That component is the token broker, which the use case ties to the plugin's oauth skill.